Among the plugins that the Claude marketplace marks "Anthropic verified" is one from ReARC Labs Inc., listed for searching, fetching, scraping, crawling, mapping and extracting web content. That plugin is called Clawifi. Its marketplace entry gives the credit line "Made by ReARC Labs Inc." and shows the verification label beside the description.